**Q: Setting backend workflows aside, what other workflows can Claude create through the WeWeb plugin? And is there anything for env vars?**

Besides its backend workflow tools, the WeWeb plugin in the Claude marketplace lists four more tools for creating workflows: `createAppWorkflow`, `createPageWorkflow`, `createElementWorkflow` and `createFunctionWorkflow`. Their names point to app, page, element and function workflows. Environment variables have a tool as well, `createEnvVariable`, which creates them. All five belong to the tool list of a plugin for building WeWeb projects using Claude, whose listing says that WeWeb MCP lets users use all the features of WeWeb's no-code editor through Claude.